When implementation capacity no longer dictates sprint planning, a team can act on user feedback right away, run more experiments and iterate more quickly. Work once judged too costly comes within reach, and months' worth of technical debt can be paid down a piece at a time. Anthropic claims these changes in project economics as a result of agentic coding, in which AI agents like Claude Code execute whole tasks, in its article "What are the key benefits of transitioning to agentic coding for software development?"